Sentry paired Seer, its debugging agent, with a Claude-powered agent that writes the patch and opens the PR (pull request). According to Anthropic's April 8, 2026 announcement of Claude Managed Agents, this lets developers go from a flagged bug to a reviewable fix in one flow. Anthropic reported that the integration shipped in weeks instead of months on Managed Agents.